A setup token for Claude Enterprise MCP tunnels has the tunnel stack's setup component create and add the certificate authority (CA), and it doesn't allow several clusters to share one CA. To use a single CA across clusters, use your own certificates: you create the CA, and an Owner or Primary Owner adds it in claude.ai.